**`text` blocks and tool-returned search results**

A standalone `text` block cannot sit next to `search_result` blocks in the same `tool_result` on the Claude Messages API; that mix fails validation. The `text` block does have a valid home one level deeper, in the `content` array of one of the search results. Placed there, the supporting text reaches Claude and becomes citable like the rest of that result.

```json
{
  "type": "search_result",
  "source": "https://docs.company.com/guide",
  "title": "User Guide",
  "content": [
    { "type": "text", "text": "Alerts can be routed to any team channel." },
    { "type": "text", "text": "This section applies to the Enterprise plan." }
  ],
  "citations": { "enabled": true }
}
```